**A quiet dashboard isn't proof of full coverage**

Before a rollout review, Lucia, an IT manager at a furniture maker, wanted to write that every computer applies the whole Claude Desktop policy. Her evidence was a month with no user notices and no events on the collector.

That evidence doesn't support the claim. The on-device policy check in Claude Desktop 5.1231.0 or later asks Claude Code whether it applies the managed policy values that Claude Desktop sent. The check passes when Claude Code applies at least one of those values, not necessarily all of them.

So a device can show no `Your organization's policy isn't fully applied on this computer` message and send no `desktop_local_policy_check_failed` event while Claude Code still leaves out part of the policy. Lucia can accurately report that the check raised no problem. She can't report from silence alone that every limit is in force.